`to_dict()` is a method on Claude API message objects in the Anthropic Python SDK, and it returns the message as a plain Python dictionary. The message itself is a Pydantic model, so this call is how you obtain an ordinary `dict` version of it. For JSON output, the related method is `to_json()`.

```python
message = client.messages.create(
    model="claude-opus-5-6",
    max_tokens=1024,
    messages=[{"role": "user", "content": "Hello"}],
)
print(message.to_dict())  # plain dict
```